Half of the tenants of a white-label garden center chatbot get answers about plant recalls; the other half get a rejected request. All tenants share one Messages API tool entry, `{"type": "web_search_20260209", "name": "web_search"}`, but each picks its own Claude model. The failures are 400 errors that say to set `allowed_callers`.

The cause is the default caller. On `web_search_20260209` and later versions of the web search tool, `allowed_callers` defaults to `["code_execution_20260120"]`, meaning that search is called from code execution so that results can be filtered (dynamic filtering). Models that don't support programmatic tool calling require `allowed_callers: ["direct"]`, and without it the API returns this 400 error. For those tenants, send:

```python
tools=[{
    "type": "web_search_20260209",
    "name": "web_search",
    "allowed_callers": ["direct"],
}]
```

Search is then called directly, without dynamic filtering.